**Q: Can I pin the Claude Code JetBrains plugin's local server to a fixed port? Also, why isn't the connection using TLS?**

The port can't be pinned. The plugin's built-in MCP server, named `ide`, listens on an ephemeral port assigned by the operating system, and that port is not configurable.

Its transport is unencrypted `ws://`. On loopback, TLS would add no protection against a local attacker, because any process able to capture the traffic can also read the auth token from the plugin's lock file. That reasoning covers loopback only. When Claude Code connects to the IDE over the network, session traffic and the auth token travel in cleartext.